`agent_token_header` is a field of an agent's MCP server entry in self-hosted Claude Managed Agents. It replaces `auth` when the MCP server should get a vault credential as well as the agent identity token, the short-lived JWT that names the agent.

```yaml
mcp_servers:
  - type: url
    name: tickets
    url: https://mcp-gateway.example.com/tickets
    agent_token_header:
      audience: https://mcp-gateway.example.com
```

The token is sent in the `Agent-Identity-Token` header without a `Bearer` prefix. `Authorization` carries the vault credential, just as it does for an entry that has neither field.